**Why auto mode looks at where a git push is going**

Code that belongs in a team's private repository shouldn't end up in a public one, yet the push that sends it there can be the same push that would be routine elsewhere. For that reason, the destination of a git push or pull request is checked in advance as public, private, or trusted. The check enforces explicit rules on where secrets, and separately information that is potentially sensitive or confidential, may be accessed and shared. Anthropic built these rules for data access and sharing into the classifier of Claude Code's auto mode.